# How to shrink a long conversation that runs on a message thread

Message Threads (beta on the Claude Messages API, header `message-threads-2026-08-12`) keeps a conversation on the server in append-only form, so earlier turns can't be swapped for a summary. Shrinking the conversation means starting a new thread.

**1. Measure from your own copy.** Token counting is unavailable for threads. Count the full conversation you hold locally, and include `system` and `tools` in the count.

**2. Skip the compaction features.** Threads support neither compaction nor compaction on demand. Setting the `compaction` parameter on a request with `thread` returns a 400, and so does sending a `compaction` block with the `compact-2026-09-04` beta header.

**3. Write the summary in your code.** If you produce summaries through Message Batches, leave `thread` off those requests, because batches don't support threads.

**4. Open a new thread.** Send the summary as an ordinary message in a create request that also carries `system` and `tools`:

```json
"thread": {"type": "create"}
```

Later turns continue from the `id` of the new response.

**5. Keep files in place.** A thread holds files by reference. Any file that the new conversation still uses must stay available.

**6. Leave the old thread alone.** No API exists for deleting a thread. The API holds it only in memory, encrypted under a server-managed key and never in durable storage, and removes it no more than 1 hour after its last use.